Attendees of Anthropic's agent-sdk-workshop need a target while they refine an agent. A good breakout, one of the repository's agent scenarios, supplies that target by including a situation in which the obvious action is a mistake that a well-prompted agent notices. "Account looks healthy but sponsor left" is one example of such a test. Breakout authors call this situation the judgment call, and they pick it while designing the scenario.